**Reading two event logs from a raw Claude API stream**

A few lines of Python are enough to log the type of every event in a streamed response. Passing `stream=True` to `messages.create()` in the Claude API Python SDK gives the raw event iterator:

```python
for event in client.messages.create(
    model="claude-opus-5-6",
    max_tokens=64000,
    messages=[{"role": "user", "content": "Explain binary search"}],
    stream=True,
):
    print(event.type)
```

The names in such a log belong to two families of three. `message_start`, `message_delta` and `message_stop` report on the whole message. `content_block_start`, `content_block_delta` and `content_block_stop` report on a single content block, such as a text block or a `tool_use` block.

Log A is a shortened illustration with one block:

```
message_start
content_block_start
content_block_delta
content_block_delta
content_block_stop
message_delta
message_stop
```

Its first line delivered the message metadata, and its last line declared the message complete. Each of those two events fires exactly once in a stream, so they act as the outer brackets of the response.

Log B illustrates an interruption:

```
message_start
content_block_start
content_block_delta
content_block_delta
```

This log ends in the middle of a block. No `content_block_stop` reported the block as finished, and no `message_stop` reported the message as complete. The program received some content, and that content is a partial response. Any consumer of a stream has to allow for this case, because an interrupted stream may leave incomplete content behind. A program that stores answers can, for example, record whether it saw `message_stop` and label the others as unfinished.